**One command for test, build and ship**

Dev runs a small startup's infrastructure and follows three steps from a sticky note for every production push. He wants Claude Code to carry them out in order, only when he says so, and in a separate context.

A Claude Code skill with task content, meaning step-by-step instructions for a specific action, covers all three wishes. His `SKILL.md` reads:

```yaml
---
name: deploy
description: Deploy the application to production
context: fork
disable-model-invocation: true
---

Deploy the application:
1. Run the test suite
2. Build the application
3. Push to the deployment target
```

`name` and `description` identify the skill. `context: fork` runs it in its own subagent context. `disable-model-invocation: true` prevents Claude from triggering it automatically, so the deployment starts when Dev types `/deploy`. The numbered list after the closing `---` holds the steps from his sticky note.